Having an IAM role is not sufficient for a workload to fetch the AWS-signed token that it exchanges with the Claude API under Workload Identity Federation (WIF). The role that an EC2 instance, ECS task, or Lambda function runs as must also be granted permission to call AWS STS, through this attached policy:

```json
{
  "Version": "2012-10-17",
  "Statement": [
    {
      "Effect": "Allow",
      "Action": ["sts:GetWebIdentityToken"],
      "Resource": "*"
    }
  ]
}
```

The single action granted is `sts:GetWebIdentityToken`.